The role question in the regulatory-legal plugin's cold-start interview carries through to every skill in the plugin, where it feeds the work-product header and the framing of outputs. If the user identifies as a lawyer, outputs are headed "ATTORNEY WORK PRODUCT." If the user is a non-lawyer, outputs get research framing, along with attorney-review checkpoints before regulator-facing steps. The plugin is published in the anthropics/claude-for-legal GitHub repository.